Some changes to a Claude API conversation have had no append-only form under preserved thinking, so making them meant editing what came before replayed thinking blocks. Two newer betas close part of that gap. Compacting the history gains an append-only form through on-demand compaction, beta `compact-2026-09-04`. Tool definitions gain one by being placed inside a message, under beta `inline-tools-2026-09-15`.